Tom, who manages a gym, asked Claude to mark up an equipment lease. The reply was a tidy list in the chat describing what should change, but the lease itself came back without any markings. He needs a file that he can open and send on.

When Claude summarizes contract edits instead of marking them in the document itself, the fix is to name the deliverable explicitly. Tom sends a follow-up message asking for:

```text
a redlined Word document with tracked changes and margin comments
```

"Redlined" means that the proposed edits appear in the contract's own text. Claude can write a script that programmatically inserts the tracked changes and comments into the file. Tom then has an editable document where he can see the exact language changes, accept or reject each suggested edit, and share the markup with his team.